Manual controls, in the audit-support skill of Anthropic's finance plugin, are controls performed by people using judgment, typically involving review and approval. The skill's examples are management review of financial statements and key metrics, supervisory approval of journal entries above a threshold, three-way match verification (PO, receipt, invoice), account reconciliation preparation and review, physical inventory observation and count, vendor master data change approval, and customer credit approval.